A contractor named Tomás is writing a Terraform module for two clients. One client hands him the identifier of the organization member it cares about. The other can give him only an email address. He wonders whether a single lookup can serve both cases.

The `anthropic_organization_user` data source in the Anthropic Terraform provider, which is in public beta, has two optional arguments. `user_id` is a String holding the ID of the User. `find_one_by` is of type Attributes, a nested set of filters that includes `email`. Tomás uses the first for the client with the identifier and the second for the client with the address:

```hcl
data "anthropic_organization_user" "by_id" {
  user_id = var.user_id
}

data "anthropic_organization_user" "by_email" {
  find_one_by = {
    email = var.user_email
  }
}
```

The schema lists both arguments under Optional.